# Worked Example: One Feature Request in the Bubble AI Agent

Suppose someone building an app on Bubble, the no-code app development platform, wants to add a feature. The steps below trace that request through the Bubble AI Agent, Bubble's Claude-powered assistant, as the Claude case study on Bubble describes it.

**Step 1: The user types.** The request goes into a chat window inside the editor. The same window would take a question about how Bubble works.

**Step 2: Bubble adds context.** On the backend, the message is enriched with the app's elements, data schemas and logic. Claude is also given extensive instructions about Bubble's visual development language and Bubble-specific tools for modifying apps.

**Step 3: The request is broken down.** Reasoning quality was one of Bubble's priorities when it compared model providers. AI Engineering Lead Zachary Tessler said it helps decompose complex and potentially ambiguous requests into discrete actions. Low latency was another priority, since the user is building in real time.

**Step 4: The agent proposes and the user approves.** User control was the third priority. Bubble wanted the plan surfaced and changes approved before anything was applied.

**Step 5: The edits are applied.** The result can include user interfaces, data schemas and executable logic, drawing on Bubble's full range of components and workflows. The agent can also access the built-in issue checker, which is similar in spirit to a type-checker on source code.

**Step 6: The user continues.** Everything generated stays visually editable with point-and-click tools.

Two extensions were still underway at the time of the case study. Bubble was connecting its app debugging tools to Claude so users could fix logic bugs directly, and it was adding multi-modal features such as sharing an app screenshot to iterate on a generated UI.